"If we let an AI loose on this, who is actually steering?" asks a staff engineer at a logistics firm. Her team's old routing application is tangled, nobody knows exactly which parts rely on which, and she refuses to rewrite everything in a single leap.

Anthropic addresses this under the heading "Agentic transformation" on its code modernization page for Claude Code. It says Claude Code performs dependency mapping, which means working out how parts of a codebase depend on one another. It also says Claude Code helps with incremental refactoring strategies, that is, plans for restructuring code in small steps. Both happen, in Anthropic's words, "while keeping humans in the loop." For the engineer, this touches all three worries: the unknown connections get mapped, the changes proceed in increments, and people stay involved in the modernization work.